**What `scroll` and `scroll_to` each require**

`scroll` needs two inputs in the browser use tool (`browser_toolset_20260801`) on the Claude API: a `target` of type `CoordinateTarget`, giving the viewport position where scrolling happens, and a `scroll_direction` of `"up"`, `"down"`, `"left"` or `"right"`. `scroll_to` needs a single one, a `RefTarget` that references an element, and it brings that element into view with no direction supplied. Both accept an optional `tab_id` that defaults to the active tab.